"Revenue by Month" names only a metric, while "Revenue grew 23% YoY" states an insight, and the second is the preferred kind of chart title. Related layout advice keeps the legend from covering the data, avoids turning axis labels 90 degrees where possible, and orders categories by value instead of by alphabet, except when a natural order exists. All of this is part of the design guidance in create-viz, the charting skill of Anthropic's Data Analyst plugin in the knowledge-work-plugins repository.